**`httpx2` as a declared dependency: when and how**

`httpx2` arrives transitively with the `anthropic` Python SDK 1.x, yet a project whose own modules import it should declare it explicitly. Two forms are valid: `httpx2>=2.0`, or a specifier matching the version that `anthropic` resolved, checked with this command:

```
pip index versions httpx2
```

The package numbers its releases on a separate line that starts at 2.0. For that reason a specifier taken from the project's former `httpx` pin, `>=0.27` for example, must never be reused.